`make show-config` prints all current configuration values in Anthropic's archived Long-Horizon Coding Agent Demo. Those variables are set in the `Makefile` or through the environment, and any of them can be overridden on the command line. The following example sets the project name, a 2.0-hour maximum session and the Bedrock model ID in one launch:

```bash
make launch PROJECT_NAME=myapp SESSION_DURATION_HOURS=2.0 DEFAULT_MODEL=us.anthropic.claude-opus-4-6-v1
make show-config
```